Marisol runs a small candle shop online. She already sends newsletters and shows signup popups on her site through Poptin, and she would like to handle that work from a conversation with Claude instead of switching tools all afternoon.

The Claude marketplace lists a plugin for this called "Email Marketing & Pop Ups - Poptin", found at claude.com/marketplace/plugins/poptin. Its listing describes two jobs: running email marketing campaigns, and managing popups and forms, both with Poptin inside Claude. Those match the two things Marisol does with Poptin already.

To get started, she opens the listing page and selects "Add to Claude", which opens in a new tab. The plugin brings a Poptin connector and four skills covering performance, audiences, email campaigns and popups.